Running SQL, validating it, building or updating a dashboard or data app, and managing filters and schemas can be requested in natural language when Claude is connected to the CorralData analytics platform. These requests work via AskCorral, according to the Claude marketplace listing. What makes them possible is the CorralData connector, which lets Claude write to boards, datasets and widgets as well as read them.